A pooled group budget, the shared monthly amount that a group's members draw from on Claude Enterprise plans (in beta), pauses usage for every member of the group once it is used up. The pause lasts until an admin raises the budget or the budget resets for the new month. Raising it takes effect immediately, so members can send messages again right away. A user in several groups is stopped by pooled budgets only when all the ones they can use are used up.